Viktor routes Claude Code traffic through his company's gateway by setting a custom `ANTHROPIC_BASE_URL`. His server's tools respond, but the instruction packs it advertises never appear, even after a restart.

Those packs are MCP skills, provided by a Model Context Protocol server, and they have model and connection requirements. The model must be a Fable model, or Claude Opus 4.8, Sonnet 5, Haiku 5.5, or later. Unless Claude Code runs on a cloud provider, it also needs a direct connection to Anthropic with feature flag fetching on.

Three connection setups are unsupported: a custom `ANTHROPIC_BASE_URL`, `apiKeyHelper`, and `ANTHROPIC_AUTH_TOKEN`. Viktor's gateway falls under the first, so he would need a direct connection to use the skills. Teams on a cloud provider follow a separate endpoint requirement instead of this list.